Checking which account a task runs under tells two similarly named Anthropic features apart. If the work happens under the agent identity (Claude's own service accounts, such as the Claude app in Slack and the Claude GitHub App), it is a Claude Tag routine. If it happens under one person's user account, it belongs to Claude Code, where the feature once called routines now goes by the name cloud scheduled tasks.